**Short on time. Can the Small Business plugin's onboarding interview be cut down?**

Yes. When the owner is short on time, the checklist of the `smb-onboard` skill in Anthropic's Small Business plugin compresses its seven-question interview to questions 1, 3 and 4: industry and business type, the top three headaches, and the tools already in use. Those three are kept because they feed the most downstream skills in the plugin. The skipped questions (team size, check-in cadence, website and brand look, and output format) keep their defaults. Output, for instance, stays as visual pages when the format question is left out.